**Glossary of fields in the project tags Admin API**

These terms come from the beta Admin API that Claude Enterprise organizations use to label claude.ai projects for cost reporting. Calls are shown in the Python SDK.

**Tag key name.** The readable category, such as `cost_code`. It's what you write in the `tags` map of `client.beta.organization.apps.projects.tags.update`.

**Tag key ID.** A string such as `tkey_011CApj74oBi3YEPAowfXi4W`. `client.beta.organization.apps.project_tag_keys.values.create` expects it as the first argument.

**`project_tag_value`.** The object that describes one entry on a tag key's list, with `project_tag_key_id`, `value`, `created_at` and `archived_at`. Submitting a value that the list already holds returns this object as it was, which makes the request safe to repeat.

**`archived_at`.** `null` on a value that isn't archived. A timestamp here means that the value is archived.

**`project_tags`.** The object that an update returns. It names the project in `claude_project_id` and reports the entire set of tags after the change, whether or not the request mentioned them. Iterate over it with `for key, value in project_tags.tags.items()`.

**`retrieve`.** `client.beta.organization.apps.projects.tags.retrieve(project_id)` reads tags without changing them and answers with a `project_tags` object too. It serves as a check before or after a write.

**`{}`.** The content of `tags` for a project that has none.

**`null` in a `tags` map.** The instruction to remove a tag, written `None` in Python:

```python
client.beta.organization.apps.projects.tags.update(project_id, tags={"team": None})
```

The reply shows what remains. Two cautions apply: usage that occurs while the tag is off stays untagged in reports, and an archived tag key or value can't be set on the project again.